`close <slug>` is the archiving subcommand of the `matter-workspace` skill in the regulatory-legal plugin of Anthropic's claude-for-legal repository, with the slug being the matter's short name.

```
/regulatory-legal:matter-workspace close <slug>
```

It moves the matter's folder from `matters/<slug>/` to `matters/_archived/<slug>/` and logs the close date in `history.md`, the matter's dated log. The skill says never to delete. Archiving is not deletion, so a closed matter remains readable for retention and conflicts purposes.